To keep one Sentry issue from producing duplicate fixes, the Sentry autofix quickstart (anthropics/claude-quickstarts) records the issue's short ID in `metadata.sentry_short_id` and treats that field as its dedupe key. The same request gives the agent what it needs to work: code through a `github_repository` resource, Sentry access through an `mcp_oauth` credential held in a vault and referenced by `vault_ids`, a budget in dollars, and its opening message in `initial_events`. All of this is passed to the Claude Managed Agents call `sessions.create`, made once per issue.